A `403 accessDenied` from the BigQuery REST API often has a two-project cause: access was granted on one project and is missing on the other. One project holds the data and is referenced in the SQL by fully-qualified table names. The other appears in the URL, as in `/projects/{p}/jobs`, is charged for the query and requires `bigquery.jobs.create`. The bigquery plugin's bigquery-api skill (anthropics/claude-tag-plugins) calls these the data project and the billing project, and notes that they can differ.